# How to upgrade an advisor tool setup to Claude Fable 5.2

The advisor tool, a beta feature of the Claude API, involves two models: the executor and the advisor. The `model` field in the advisor tool definition selects the advisor, which must be at least as capable as the executor. You can upgrade both models or the advisor alone.

## Moving the executor

1. Change the executor to Claude Fable 5.2 or Claude Mythos 5.2.
2. In that same change, set the advisor tool's `model` to `claude-fable-5-2` or `claude-mythos-5-2`. These executors take no other advisor. Leaving Claude Fable 5.1, Claude Mythos 5.1 or any other model in place returns a 400 `invalid_request_error`.
3. Roll the change out in new conversations.

The third step exists because of the prefix check, which the API uses to test whether `system`, `tools` or any earlier message has changed since a thinking block was produced. A new advisor `model` is an edit to `tools`. On Claude Fable 5.2 and Claude Mythos 5.2, a request that returns earlier thinking blocks after that edit fails the check and gets a 400 error. The way around the error is to set `thinking.block_binding.prefix_mismatch_behavior` to `"drop_block"`, a beta option that needs the `thinking-binding-controls-2026-08-01` header and drops the affected thinking blocks.

## Moving only the advisor

Leave the executor as it is and set the advisor's `model` to `claude-fable-5-2`. Every executor model accepts that advisor.

## Checking code that reads the advice

Advice from a Claude Fable 5.2 advisor comes back encrypted. If any of your code reads the advice text, review it against the advisor tool's result variants before you switch.